The file-sourced `document` block limit for `initial_events`, the events sent when creating a Claude Managed Agents (beta) session, is 100. The count covers the whole list rather than each event separately, and going above it returns status 400. A different limit governs the size of the create request: a body larger than 32 MB is rejected with status 413.